**Troubleshooting: a List Review Cases script copied to Claude Platform on AWS**

*Situation.* You have a curl script that lists review cases (Anthropic's records of flagged messages) through the beta List Review Cases endpoint on the direct Claude API, and the copy you made for Claude Platform on AWS does not work. Compare it with the AWS form of the call:

```bash
curl https://aws-external-anthropic.$AWS_REGION.api.aws/v1/compliance/review/cases \
    -H 'anthropic-version: 2026-10-21' \
    --aws-sigv4 "aws:amz:$AWS_REGION:aws-external-anthropic" \
    --user "$AWS_ACCESS_KEY_ID:$AWS_SECRET_ACCESS_KEY" \
    -H "x-amz-security-token: $AWS_SESSION_TOKEN" \
    -H "anthropic-workspace-id: $ANTHROPIC_AWS_WORKSPACE_ID"
```

*Check the host.* The AWS hostname is `aws-external-anthropic.$AWS_REGION.api.aws`, not `api.anthropic.com`. The region is part of the hostname, so confirm that `AWS_REGION` has a value in the shell running the script. The path after the host stays `/v1/compliance/review/cases`.

*Check the authentication.* A leftover `Authorization: Bearer $ANTHROPIC_API_KEY` line belongs to the direct API. On AWS the request is signed with SigV4, the AWS request-signing scheme, in place of a bearer API key. Three pieces do this in curl: `--aws-sigv4` with the string `aws:amz:$AWS_REGION:aws-external-anthropic`, `--user` with the access key ID and secret access key joined by a colon, and an `x-amz-security-token` header carrying the session token. The region variable therefore appears twice, once in the URL and once in the signing string.

*Check the workspace header.* Anthropic's AWS example includes `anthropic-workspace-id`, filled from `ANTHROPIC_AWS_WORKSPACE_ID`. The example calls for the direct Claude API and for Google Cloud omit that header, so a script copied from either one will lack it.

*Leave the version alone.* `anthropic-version: 2026-10-21` is the same value that the direct API example sends.